Tomás has one week to prototype video calls for a real estate agency's iPhone app, and he doesn't know what order to build things in. The Zoom plugin for Claude, partner-built and published in Anthropic's knowledge-work-plugins repository, has an iOS Video SDK skill that lays out a primary implementation path in five steps:

1. The backend generates a short-lived Video SDK token.
2. The app initializes the Video SDK and registers delegates, which receive the SDK's events.
3. The app joins the session with the user identity plus the token.
4. The app maps participant and media delegate events to UI state.
5. The app handles leave or disconnect with explicit cleanup.

Only the first step runs on the server; the skill keeps the SDK key and secret there. In this order, the token exists and the delegates are registered before Tomás's app joins.